The Configure page is where a Claude Tag channel manager does the work of setting up Claude for a Slack channel. It opens on claude.ai from the **Configure** link in any Claude reply, and its settings are split into tabs. A channel manager is a member of the Claude organization who can set up Claude in specific channels without holding the Owner role, an option available on the Enterprise plan. One condition applies on the Slack side: the manager has to be a member of the channel.